A translation bureau has dozens of agents, and project managers put some on hold through the week. The admin is tempted to restore the database first and look up the held agents afterward.

On self-hosted Claude Managed Agents, the lookup belongs before the restore. As an administrator, read every page of:

```
GET /v1/agents?include_archived=true
```

Note each agent whose `status.type` is `pausing` or `paused`. On Kubernetes, read it again just before stopping the servers. After the restore, pause each noted agent again.

Looking afterward costs more, because the restored list lacks pauses that came after the backup. If that's the only list available, note its `pausing` and `paused` agents, then pause every agent, archived ones included. An agent that wasn't noted may be unpaused later only if you're sure that it wasn't paused before the restore.